# Design note: keeping a local plugin inventory accurate

**Goal.** Maintain a table of the plugins in a Claude Enterprise organization, using the Plugins API for current state and the Compliance API Activity Feed for change events.

**Keys.** The plugin, version, and marketplace IDs in feed events are the IDs that the Plugins API returns, so no mapping table is needed. The consumer must tolerate an event that names a marketplace the API does not list, such as a marketplace of plugins that Anthropic publishes.

**Events that refresh one row.** `claude_plugin_updated` signals a new version uploaded to an existing plugin. `claude_plugin_served_version_updated` signals a change in the version members are served. `claude_plugin_deleted` covers a plugin deleted on its own, whether through the API or in claude.ai.

**Events about marketplaces.** `marketplace_created` fires when the first upload creates the library marketplace. `marketplace_updated` fires when a marketplace's default installation setting changes, or when an administrator or owner starts a synchronization in claude.ai. `marketplace_deleted` fires once when a marketplace is deleted in claude.ai together with its plugins.

**Why events alone were rejected.** A plugin can disappear with no per-plugin event when a Git synchronization removes it, when its marketplace is deleted, or when a member's account or the organization is deleted. The Plugins API does not report deletions either. A deleted plugin is absent from the next list.

**Decision.** A periodic job lists the full inventory with `GET /v1/organizations/plugins` and marks stored IDs that did not come back as removed. The job passes each `next_page` cursor as `page` until `next_page` is `null`. It compares IDs only after that point, because a short or empty page is not always the last one.